# Duration and cost on Seedance 2.0, as the QuickDesign skill describes them

Seedance 2.0 is one of the video models that QuickDesign's command-line tool can drive. According to the QuickDesign skill (the quickdesign plugin in anthropics/claude-plugins-community), it accepts every whole number of seconds from 4 through 15, and also `"auto"`, which lets the model pick. The shortest clip is 4 seconds, not 1, and nothing requires rounding to 5, 10 or 15. Legacy Seedance 1.x accepts only 5 or 10 seconds, and the skill says to always use 2.0.

This range matters because price follows length. The skill states that cost is linear per second, about 40 credits per second for 1080p reference-to-video (R2V) generation, and it reports these figures as validated empirically:

| Duration | Credits |
|---|---|
| 4-5s | 160-200 |
| 8s | 320 |
| 11s | 440 |
| 12s | 480 |
| 13s | 520 |
| 14s | 560 |
| 15s | 600 |

To find the tightest length for a segment, which is one generated clip, the skill has Claude count the words in that segment's script and compute `ceil(words / 2)` seconds. The divisor comes from a natural speaking pace of about 2 words per second; 2.5 words per second is faster but still natural. A result below 4 is raised to 4. A result above 15 means the text does not fit, and it is split into two segments at a sentence boundary.

The skill argues that this tight picking saves real credit. A segment set to 11s instead of 15s costs 160 credits less, and a 3-segment ad averaging 12s per segment instead of 15s saves about 360 credits per video.